An office manager at an architecture practice is asked to approve a new add-on for the team's proposal writing. Before agreeing, Daniel wants to know whether anyone has confirmed who built it.

The add-on is the Proposal & eSign Proposals plugin, made by Automations.app, and its page in the Claude marketplace answers his question in the field labelled "Developer tier". The value shown there is "Verified". The marketplace explains the label in one sentence: "Verified plugins come from developers whose identity Anthropic has verified." Daniel can therefore note that the plugin carries the Verified tier and that Anthropic has verified the identity of its developer. The statement concerns who the developer is. Next to it, the page names the maker with the line "Made by Automations.app".